Separating reading from rendering lets the hillclimb report tooling stay indifferent to how a team stores its eval runs. One side understands the layout on disk, and the other side produces `report.html` from the state it receives without regard to that state's origin. The boundary between them is one function that accepts a path and gives back a dict in the hillclimb state schema (v2). That function is the adapter's only contract:

```
adapter.load(path) -> dict
```